A community garden's plot-booking website loses people at the registration form. The volunteer who built it notices that many members already use Claude and would rather not invent another password.

Signing in with Claude fits this case. Support for it launched in beta on December 16, 2026. It let users sign up or sign in with their Claude account from a connector, an app, or a website. A first-time gardener could sign up that way, and a returning member could sign in with the same Claude account.

To begin, the volunteer creates an app for signing in with Claude in the Claude Console. As of that date, no access request was needed. The app is tested with up to 10 test users and then published for review. The feature was in beta, which is worth weighing before retiring the existing form.